Each Monday, a newsroom editor plans the week's business coverage. He wants to know which companies report results, which are going public, and which shares are moving most. He also needs lists of securities limited to one country.

The Twelve Data connector for Claude handles both jobs. For events, it can monitor earnings calendars, IPO calendars (initial public offerings, when a company first lists its shares), dividends, splits and market movers. For lists, it can search and filter instruments, meaning tradable assets such as stocks or ETFs, by exchange, type or country. The editor asks in plain English, for instance for upcoming IPOs or for ETFs on a given exchange, and the connector chooses the endpoint and builds the parameters itself. No API knowledge is needed for either kind of request.